Model generation decides what US-only inference costs for a workspace that Claude Platform converted from the old global routing opt-out. Calls to Claude 4.6 and later models come under current data residency pricing, which sets US-only inference at 1.1x the standard rate for input, output, cache write and cache read tokens. Calls to legacy models see no price change. The conversion in question is the automatic migration that set `allowed_inference_geos: ["us"]` and `default_inference_geo: "us"` on opted-out organizations' workspaces.